The `id` attribute of `anthropic_federation_rule_workspace`, a resource in the public beta Anthropic Terraform provider, is a read-only String. Its value is the tagged ID of the workspace that the federation rule is enabled for. The schema describes it with the same wording as the required `workspace_id` argument: "Tagged ID of the workspace to enable this rule for."